# Row summaries in Claude Code's agent view

Agent view, which you open with `claude agents`, lists your background Claude Code sessions as rows on a single screen. It is in research preview, so its interface and keyboard shortcuts may change. Every row carries a one-line summary written by a Haiku-class model, which tells you what the session is doing, what it needs or what it produced without your opening the transcript. A working row reports what the session says it is doing, and a blocked row displays the question it is asking.

Two separate mechanisms keep that line current. While a session is actively working, Claude Code refreshes the text from the session's own recent output, no more than once every 15 seconds, and no model request is sent for that refresh. The summary model writes a new summary at the end of each turn, and during a long turn it rewrites the line every few minutes so that a busy row does not keep showing outdated text.

Those model-written summaries are what cost money. Each end-of-turn summary and each mid-turn rewrite is one short request through your normal provider, billed and handled under the same data usage terms as the session. With a third-party provider or gateway, the model in `ANTHROPIC_DEFAULT_HAIKU_MODEL` writes them. If that variable is unset, your provider's model for background tasks is used.

The grouping of the list changes how the line begins. In the default grouping by state, the group header already names the state, so the row holds only the summary. When the list is grouped by directory, the state leads the summary as a colored word:

```text
Needs input · double jump or wall climb?
```